**Q: There's no Helm release to uninstall on our side, since Argo CD manages the old beta MCP tunnel. How do we take it down?**

Turn off automated sync first. Then run the scale-down and wait commands, without `helm uninstall` or the `&&` that would precede it:

```bash
kubectl -n mcp-tunnel scale deployment/mcp-tunnel --replicas=0
kubectl -n mcp-tunnel wait --for=delete pod --timeout=330s \
  -l app.kubernetes.io/instance=mcp-tunnel,app.kubernetes.io/component=gateway
```

When the pods are gone, delete this install's Application in Argo CD. Teams that use `kubectl apply` run the same two commands and finish by deleting the resources in the install's manifests from the cluster.

This applies to each install of a Claude Enterprise tunnel marked "This is a beta tunnel" that you're replacing. Use the old install's name (`mcp-tunnel` by default), because commands naming `mcp-tunnel-3` hit the new install.